**Easy questions and hard ones in the same tool**

An engineering consultancy runs an internal helper for its staff. Some requests are trivial, such as rewording a sentence in a report. Others ask it to weigh several design options against each other. Mei, who looks after the tool, wants the hard requests handled with care, but she doesn't want a long deliberation over a one-line edit.

Claude Opus supports reasoning, which covers both cases. Reasoning here means that the model can give quick responses to simple tasks or spend time thinking through more complex problems. With Opus behind the helper, the rewording request can get a quick reply, while the design comparison can get more thought.

Mei should weigh this against the trade-off that comes with Claude Opus, which is moderate latency and higher cost. That price buys Claude's highest level of intelligence.